Two features of a podcast-hosting company's internal tool behave differently, and the developer wants to know why. When a producer asks for the show notes, the transcript and the guest bio by name, Claude Fable 5.1 requests all three at once. When the same model works as a coding agent on the RSS feed generator, it sometimes opens one file, waits for the result, and only then opens the next.

Both behaviors are normal for Claude Fable 5.1. A request that explicitly names several things to fetch usually produces parallel tool calls, meaning several `tool_use` blocks in one response. Coding and computer-use loops are the exception: custom coding agents, bash-and-editor harnesses and computer use. In those loops the task only implies the next independent calls, and the model might issue them one per turn. A short batching instruction added to the current request addresses this.